A hardware support engineer has a helper that reads huge device logs and reports back briefly. She wants fewer agents but does not want those logs flooding the main conversation.

The single loop plan in the support-desk example of Anthropic's single-agent-loop-kit repository ("as-tool" run, audited 2026-10-09) gave its diagnostics subagent the verdict `as-tool`, so diagnostics is called as a tool. It reads a 900-line device log, about 31,200 median input tokens per call, and hands back five sentences; the main agent has no use for the full log.

Confidence was only medium. Just 7 of the 900 lines matter (5 ERR, 2 WARN). If `fetch_device_logs` could filter by level, the read would drop to a few hundred tokens, and the better plan would be `fold` into the main agent with a better tool. The plan left that question to the owner.